**Q: I'm setting up the scribe skill from the Zoom plugin for Claude. When I check my config, the API key shows up as `${ZOOM_API_KEY}`. It isn't empty, so I figure it counts as configured?**

It does not. The environment-variable reference for the scribe skill, part of the partner-built Zoom plugin in Anthropic's knowledge-work-plugins repository, gives this warning: "Do not treat shell placeholders such as `${ZOOM_API_KEY}` as valid configured values."

A shell placeholder is text that stands in for a variable's value. The literal string `${ZOOM_API_KEY}` is the placeholder and not your key, even though it is non-empty. The variable needs the actual Build-platform issuer key. The warning names `${ZOOM_API_KEY}` only as an example, so it covers other placeholders of that kind as well.